**Q: Claude Code read a bunch of files, tried a fix, and it flopped. I was about to reply "nope, try something else." Is there a better way to handle this?**

Often there is. Anthropic's April 2026 guide to Claude Code session management says rewinding is often the better approach to correction. Its example has Claude read five files and try an approach that fails. The instinct is to type "that didn't work, try X instead," but the better move may be to rewind (double-tap Esc or run `/rewind`) to just after the file reads and re-prompt with what you learned:

"Don't use approach A, the foo module doesn't expose that—go straight to B."

This keeps the useful file reads in context and drops the failed attempt.